**My research assistant uses Claude with web search and also lets it crunch numbers in the sandbox. Am I paying extra for the code it runs?**

Not if the web tool version is recent enough. On the Claude API, code execution is free when the request includes `web_search_20260209` (or later) or `web_fetch_20260209` (or later). Code execution tool calls in that request add no charges beyond standard input and output token costs.

This covers code that Claude runs directly, as well as the code execution behind dynamic filtering, where Claude filters web results in the sandbox before they reach the context window. The condition applies per request. A request that includes neither of those tool versions falls under standard code execution pricing, which is based on execution time.